`claude plugin update <plugin> [options]` is the Claude Code shell command that moves a plugin to the latest version its marketplace offers. The plugin argument can be qualified as `name@marketplace`:

```bash
claude plugin update formatter@my-marketplace
```

The updated version loads in your next session. To pick it up in a session that is already running, run `/reload-plugins` inside that session after the update.